A hand-written retry is one of the ways a Claude Platform application can recover from a refusal, meaning a request that a Claude model declined. The application's own code does both jobs: it detects that the request was refused, and it sends that same request to a second model. Server-side fallback and client-side fallback through SDK middleware are the other ways of falling back. Anthropic publishes a worked example of the hand-written approach under the title "Retrying a refused request on another model."